**Plan approval request not written to the lead's inbox**

```text
Failed to write the plan approval request to the lead's inbox — plan not submitted; try again
```

In a Claude Code agent team, this error means a teammate's plan never reached the lead because the mailbox write failed. The plan approval request is the teammate's submission of its plan, distinct from the plan approval, which is the lead's decision to approve it. The teammate remains in plan mode until a resubmission goes through.